JIT (Just-in-time) and SCIM provisioning for a Claude or Claude Console organization build on single sign-on (SSO), which has to be in place first. The SSO setup includes two parts: verifying the organization's domain and configuring SSO with the Identity Provider (IdP). Provisioning setup also depends on the role of the person doing it. In Claude that person needs the Owner role, and in Console the Admin role.